# Decision guide: choosing a model for budgeted thinking on Google Cloud

Teams that use Claude Models on Google Cloud pick between an Anthropic managed offering and a Google managed one. For extended thinking, the legacy feature in which a request sets `thinking` to `{"type": "enabled"}` with `budget_tokens`, that choice changes nothing. Both offerings support the same four models with the same statuses, and both expose the feature through the Messages API only, as every other supporting platform does. The decision comes down to the model.

**The code runs on Claude Opus 4.5.** Extended thinking is available on both Google Cloud offerings. The same model keeps available status on the Claude API, Amazon Bedrock (bedrock-runtime), Claude Platform on AWS and Microsoft Foundry hosted on Anthropic. Two destinations do not list it: Amazon Bedrock outside bedrock-runtime, and Microsoft Foundry hosted on Azure.

**The code runs on Claude Haiku 4.5.** The status is available on both Google Cloud offerings and on every other platform that has the feature, including the two that omit Claude Opus 4.5.

**The code runs on Claude Opus 4.6 or Claude Sonnet 4.6.** Extended thinking is deprecated for these models under Anthropic management and under Google management alike. Plan a move to adaptive thinking, the recommended alternative: remove the budget, set the type to `"adaptive"`, and pick an effort level.

**The code was prototyped on Claude Mythos Preview.** Neither Google Cloud offering lists it for extended thinking. The Claude API is the one platform that does.

**The code targets Claude 4.7 or a later model.** Leave `budget_tokens` out, because these models reject extended thinking with a 400 error.